**Q: Silly question, but those words next to the little loading animation in Claude Code: are they hardcoded, or can I swap in my own?**

A: They can be customized. The animation is called the spinner, and the words are its verbs. Claude Code 2.1.23, released on January 29, 2026, added a setting named `spinnerVerbs` for customizing them. Don't mix it up with `spinnerTipsOverride`, a separate setting that arrived later in Claude Code 2.1.45 (February 17, 2026) and customized the spinner's tips. For the verbs, `spinnerVerbs` is the setting you want, on version 2.1.23 or later.